A data-analytics company runs long report-building jobs on Anthropic's Claude Managed Agents service. Anthropic flags a message from one job, and the engineer needs to know which run produced it. For a second flagged message, the read comes back as not found.

On Claude Platform, the Safety Cases API (beta, part of the Compliance API) covers the first message. Reading it returns the stored request and response in `details.content`. The engineer reads the session's ID from there, the same way as from a Transcript file, which is a file that Anthropic writes for a message to a workspace's Case bucket.

The second message needs the file itself. Some flagged messages from Managed Agents sessions return a 404 error when read through the API. For those, the engineer opens the Transcript file in the workspace's Case bucket and takes the session's ID from it.